**Skipping a response may cost cached tokens**

An application sometimes omits one of Claude's responses from the history it sends back, and sometimes a response comes back empty. With async tools on the Claude Messages API, either situation makes the next step riskier for prompt caching: invalidation can reach back to the previous tool result and cover everything after it. The step in question is sending a late result, meaning output from an async call that arrives later. In the usual case it disturbs nothing cached, since its position is the tail of `messages`.